Creating, running, pausing, resuming and reactivating a campaign each have a dedicated tool in a local search plugin on the Claude marketplace. In that order, the names are `createLocalFalconCampaign`, `runLocalFalconCampaign`, `pauseLocalFalconCampaign`, `resumeLocalFalconCampaign` and `reactivateLocalFalconCampaign`. For campaign reports, Claude can use `listLocalFalconCampaignReports` to list them and `getLocalFalconCampaignReport` to retrieve one. The plugin supplying all seven is Local Falcon.